**Q: A tutorial I read said roots are the standard way to tell an MCP server which project folder to work in. Should my new server use them?**

No, that advice is out of date. In the Model Context Protocol (MCP), Roots is the feature through which a client lists relevant directories and files for a server, and it is deprecated as of protocol version `2026-07-28`. New implementations SHOULD NOT adopt it.

There are three recommended ways to get a directory or file to a server instead:

- pass it as a tool parameter,
- identify it with a resource URI,
- set it in the server's configuration.

The same three options are the migration path for code that already relies on Roots: existing implementations SHOULD move to one of them.